# How to change what the MCP Inspector presents to a server

Several options in the MCP Inspector web client's per-server **Server Settings** alter how the Inspector behaves as an MCP client. Open them from the settings control on the server's row in the Servers screen.

**1. Select the protocol era.** **Protocol Era** accepts `legacy`, `auto` or `modern`. For modern-era connections, **Log Level per Request** sets the log level stamped on each outgoing request by default; choose `off` to opt out.

**2. Vary the declared extensions.** **Advertised Extensions** controls what the Inspector declares in `capabilities.extensions`. Treat it as a debugging knob, because a server may legitimately register different things depending on what the client advertises. To observe this, use the `test-servers/configs/advertised-extensions-http.json` fixture: uncheck the Tasks extension, reconnect, and one tool disappears.

**3. Set roots.** **Roots** holds the roots that the Inspector advertises through the `roots` client capability. A server can ask for them: `@modelcontextprotocol/server-filesystem` calls `roots/list` to find out which directories it is allowed to use.

**4. Examine pagination.** With **Fetch Lists One Page at a Time** off, the Inspector aggregates all pages of a list automatically on connect. With it on, each list loads only page 1 and shows a **Load next page** control along with an *N pages loaded* status. The `test-servers/configs/pagination-http.json` fixture demonstrates the difference by splitting 12 tools, resources and prompts into three pages each.